Testers of an internal coding tool keep saying that its GitHub assistant talks too much. The contractor who maintains it has been creating a whole new agent every time he rewords the instructions, and his workspace is filling with near-duplicates.

With Claude Managed Agents he can change the system prompt, the standing instructions stored on the agent, by updating the agent he already has. In the Python SDK the agent ID goes first as a positional argument, and `version` and `system` follow as keyword arguments:

```python
updated = client.beta.agents.update(
    agent.id,
    version=agent.version,
    system="You navigate GitHub repositories. Be terse.",
)
```

`client` is an `Anthropic()` instance and `agent` is the existing agent object. The call produces a new version, available as `updated.version`. Because he passes the current `version`, a concurrent update from another process causes his call to be rejected instead of overwriting that change.